**Why a large image can reach Claude at a smaller size**

If you send the Claude Messages API an image bigger than the model's maximum image size and configure nothing, the server shrinks it until it fits. No notice comes back, so the model may be looking at different dimensions than your original without your knowing. This is the default value, `"downsize"`, of the image block setting `transformations.oversized_image`. Written explicitly, the default looks like this:

```json
"transformations": {"oversized_image": "downsize"}
```